**Writing retry logic for the Access Transparency transparency log. What do 401, 403, 429 and 503 mean here, and does the log get its own rate limit?**

It doesn't. The transparency log endpoints (beta) share the Compliance API's rate limit for each parent organization. A `429` means you were rate limited, so honor the `retry-after` value. A `503` means the log is temporarily unavailable, and you should retry with backoff.

The other two point at your key. `401` says it is invalid, deactivated or expired. `403` says it lacks the required scope, `read:compliance_activities`.

One error parser covers everything: each endpoint, including those that normally return text or binary data, reports errors in the standard Compliance API JSON error envelope.